**Q: We're building a settings screen for Zoom Phone users: audio clips, line keys, the caller ID they show, blocking incoming callers. Does one scope handle changes to all of that?**

The classic OAuth scope `phone:write` has APIs in all four areas, according to the Zoom plugin's classic scopes reference in `anthropics/knowledge-work-plugins`. For audio, it lists "Add audio items", "Update an audio item", "Delete an audio item" and "Add an audio item for text-to-speech conversion". For line keys, it lists "Batch update line key position and settings information", "Batch update device line key position" and an API to delete a line key setting. It also covers adding and removing users' customized outbound caller ID numbers, and adding or deleting an extension's inbound block rule.